A surf-forecast site has two ways of calling Claude: a small curl script and an application built on an Anthropic SDK. Once the application moves to the SDK release for API version `2026-10-21`, its requests carry the key differently from the script's, and the maintainer wonders which one is now wrong.

Neither is wrong. The Claude API accepts an API key in the `X-Api-Key` header or in `Authorization: Bearer <key>`. The upgrade changes which of the two headers the SDKs and the `ant` command-line tool choose:

```text
# Before
X-Api-Key: <key>

# After
Authorization: Bearer <key>
```

The curl script can keep its key header and change its version header to `anthropic-version: 2026-10-21`. The places to check are proxies, gateways and program code that read or set `X-Api-Key`, since the upgraded SDK now puts the key in `Authorization`.